A person who has never held a conversation with Claude and wants to use it for everyday work can learn from that starting point on Claude Academy. One course runs from the first conversation and effective prompting to projects, artifacts, skills, and connected tools. Its name is Claude 101, and the Claude for higher education collection includes it as a "Start here" course.